**How do we opt out before MCP skills become the default in Claude Code for our Team plan?**

MCP skills (skills served by MCP servers) turn on by default on January 21, 2027 for Team and Enterprise members who sign in with `/login`. Change both of these before that date:

1. For connectors, an Owner opens **Organization settings > Connectors** and selects **Keep disabled** for **Skills over MCP**.
2. For other servers, including plugin servers, set `disableDirectMcpSkills` to `true` in a managed settings source that you already use.

An Owner who can't find the **Keep disabled** button has nothing to select, because in that case connector skills don't change on January 21. The `disableDirectMcpSkills` step is separate and governs the servers that aren't connectors.